Before submitting a Claude Code plugin to Anthropic's directory (the plugin and connector catalog for claude.ai and Cowork), an author can catch reasons for refusal locally. The local run is partial: it performs some of the directory's checks, which is why the plugin pre-submission checklist on claude.com is still needed afterward. On Claude Code v2.1.305 or later, the author points `claude plugin validate` at the plugin's directory and adds the `--profile directory` flag:

```bash
claude plugin validate ./your-plugin --profile directory
```